**Q: Bedrock Managed Agents beta: how do I see every thread in a session?**

Call the List Session Threads endpoint of Anthropic's beta Managed Agents API for Amazon Bedrock. It is a GET request on the session's `threads` collection:

```
GET /anthropic/v1/sessions/{session_id}/threads
```

Replace `{session_id}` with the ID of the session whose threads you want. This path takes no thread ID, since it addresses the collection of threads under one session. The path begins with `/anthropic/v1/`. The other thread endpoints on Bedrock, which get a thread, archive it, list its events or stream its events, all extend this same path with a `{thread_id}` segment.